Working under HIPAA does not force a developer to give up Claude's reasoning step in the Messages API. Requests to `/v1/messages` may let Claude work through a problem before answering, since that feature, called thinking, is HIPAA eligible. What has to stay out of the request is the short status line that can be displayed during the reasoning. That status line comes from thinking titles, which hold no HIPAA eligibility and are requested with the `thinking-display-titles-2026-12-01` beta header. A HIPAA-enabled organization that includes the header gets a 400 error back.